# How to prepare Claude Cowork for an on-call handoff brief

These steps give Claude Cowork the systems and files it needs to write the brief that an outgoing on-call engineer passes to the next one.

**1. Connect your tools.** In Cowork, go to Customize → Connectors. A connector lets Cowork work directly with one of your systems, and you stay in control of permissions and access. Three connectors serve a handoff:

| Connector | What it contributes | Notes |
|---|---|---|
| PagerDuty | Every page from your shift, with ack time, resolution and the alert that fired | |
| Slack | The incident channels and #support-escalations, showing what customer support raised during the week | |
| GitHub | Every production deploy that shipped during your shift, with the change summary | Optional |

**2. Build the working folder.** Drag your handoff template, last week's brief and the runbook index into a single folder, then point Cowork at it. A folder for week 17 might look like this:

```
Platform / Oncall / 2026-W17
  handoff-template.md
  handoff-2026-W16.md
  runbook-index.md
```

The folder is both input and output. Cowork takes the template from it, then saves the finished brief and the watch-list back into it.

**3. Turn the folder into a project.** Create a Cowork project from your on-call folder. The template, the channel list and the severity definitions then stay attached for each rotation, so you do not have to supply them again every week.